**Offering 1M context without an `inferenceModels` entry**

On third-party (3P) deployments of Claude Desktop, an administrator did not have to list a model in `inferenceModels` to give users its 1M context once v1.24012.0 shipped on 2026-07-21. The condition was that the model had been discovered through the gateway and that `/v1/models` reported the capability for it. Models meeting that condition gained the 1M context option in the model picker.